# Troubleshooting: Claude Prompt Caching Shows No Cache Reads

**Applies to:** prompt caching with Claude on Google Cloud's Vertex AI.

**What healthy behavior looks like.** Two values in a response's usage field describe the cache. `cache_creation_input_tokens` counts the tokens Claude wrote to the cache and appears on the first request with cacheable content. `cache_read_input_tokens` takes its place on later requests that repeat identical content.

**Symptom: every request reports `cache_creation_input_tokens`.**

*Possible cause: the content is changing.* The cache matches only identical content. A one-character difference in a tool schema description, a system prompt or any other cached content invalidates the entry, and Claude builds a new one as if it had never seen the text. Compare two consecutive requests character by character and look for anything your code alters between calls.

*Possible cause: the entry expired.* The Claude Academy course "Claude with Google Cloud's Vertex AI" states that the cache lives for 5 minutes. Check how much time passes between the write and the request you expected to read from it, and retest with two requests sent close together.

**Symptom: nothing is written to the cache.**

*Possible cause: too little content.* A cache breakpoint, the point marked with a `cache_control` field, stores nothing when the content up to that point falls under the minimum length. A short tool list marked on its own can hit this limit. With no write on the first request, later requests have no entry at that breakpoint to read.